After hearing that Claude Sonnet 4.6 left the model selector on December 8, 2026, a novelist on the Ultra plan starts copying her brainstorming chats into a text file, one message at a time. She wants her own copy of the character notes she developed with that model.

Claude has a more direct route: exporting her Claude data. Users who want to keep a copy of their chats, Sonnet 4.6 chats included, can export their data at any time. There is also no rush caused by the model change itself. When Sonnet 4.6 was removed on the Free, Pro, Max, and Ultra plans, the chats made with it stayed in users' accounts and nothing was deleted.